# How to source a part and carry the price into a quote

These steps use two skills from Anthropic's Claude for Manufacturing plugin, a reference implementation provided as is: `supplier-quote-request` and `quote-build`.

1. **Start the request.** Say "Source this part" or "We need an alternate supplier". `supplier-quote-request` assembles the outgoing package and lists what a complete package needed that it could not find.
2. **Resolve any stop.** If the drawing revision in your library disagrees with your ERP (the plant's business system), the skill stops outright. It also warns loudly when a part has exactly one qualified supplier.
3. **Review the bid format.** Suppliers are told to return a unit price at each quantity, tooling priced separately and a split lead time, so that bids can be compared.
4. **Have your buyer send the emails.** Candidates come from the approved supplier list, and each gets one draft email for the buyer to send.
5. **Watch the tracker.** It chases quiet suppliers and never closes the event on them.
6. **Compare.** Every bid is read into one shape, with its omissions listed. You receive a side-by-side comparison for each quantity break and a recommendation.
7. **Decide.** The skill never awards. Once the buyer chooses, it records who decided and when, and the winning price enters the quote as a sourced outside-processing line.
8. **Price the job.** Say "Build the quote". `quote-build` takes material at what you paid on a named purchase order, not at standard cost, and prices labor and machine time against the routing. Setup is spread afresh over each quantity break, and margin sits on a separate line.
9. **Confirm the date and handle pushback.** The skill tests the date against real shop load first. A customer counter leads to an in-place revision that logs what changed and the reason.